**My Claude Code skill has grown big, and I assumed everything has to be crammed into the one SKILL.md file. Is that right?**

No, a larger skill doesn't have to be a single long file. Claude Code skills can be organized with three techniques: progressive disclosure (revealing detail in stages instead of all at once), reference files, and executable scripts. SKILL.md is where a skill starts, and these techniques give a bigger skill its structure. The Claude Academy course "Introduction to agent skills" lists organizing larger skills with progressive disclosure, reference files, and executable scripts among the things you can do by the end of it.